# How a host verifies a skill served over MCP

The Skills extension of the Model Context Protocol (`io.modelcontextprotocol/skills`) lets an MCP server publish Agent Skills, which are directories containing a `SKILL.md` file and optional supporting files. The host, meaning the application that loads a skill for the model, first obtains a skill entry from `skills/list` or `skills/get`. An entry carries the skill's frontmatter and, unless its content is dynamic, a manifest of its files.

The host keeps the entry that it used for loading for as long as it acts on the skill. That period runs at least until the skill's `SKILL.md` has left model context.

When the entry has a manifest, three duties are mandatory for the host:

1. It reads only files whose URIs appear in the retained manifest.
2. It checks the raw byte size and the SHA-256 digest of every file before using that file.
3. It parses the frontmatter of `SKILL.md` and compares it, one field at a time, with the entry's `frontmatter`.

Content that fails any check must not be used. If the failure comes from stale metadata, the host recovers by calling `skills/get` to refresh the entry.

A passing check has a narrow meaning. Matching digests show that the bytes agree with the manifest that the server published, and they say nothing about whether the content deserves trust. The host must still handle skill content as untrusted input. Running code on the host side, or honoring a permission grant such as `allowed-tools`, requires explicit approval from the user for that particular skill.